**Decision guide: which CSV file to download from Claude for Government tenant analytics**

This guide is for tenant administrators who report on usage and estimated spend across several organizations with the beta **Analytics** page in the Claude for Government tenant admin portal. If you manage only one organization, the Analytics page in the organization admin portal is the right tool instead.

First load the days and organizations that the export should cover, then click **Download CSV** and choose by need:

| You need | Choose | Lines in the file |
|---|---|---|
| One tenant-wide figure | **Totals** | One line for all selected organizations together |
| A comparison of organizations | **By organization** | One per selected organization, even one with no usage |
| Detail on what was used | **By organization, product, and model** | One per organization, product, and model with usage |
| A split by billing account | **By billing account** | One per billing account with a selected organization |
| The grouping that you loaded on screen | **This table** | The loaded table, up to 50,000 rows |

Two files are conditional. **By billing account** is in the menu if the tenant's organizations use more than one billing account. **This table** is for ranges of up to 31 days, and the menu omits it when the table has one row per organization, because **By organization** holds those rows.

A headcount needs **Totals**. In **By organization** and **By billing account**, a user who moved between organizations can be counted in more than one line, so the columns that begin with `active_users` can't be added up. The column `active_users_counted_once` in **Totals** gives the count without repeats.